**Q: New to this. What kind of files do I gather for Clinical Trial Forecast, and can I just throw in the PDFs I already have?**

Anthropic's Clinical Trial Forecast skill works from source files that you provide, and they come in two groups. The first is ClinicalTrials.gov records in API v2 JSON format. The record of the trial you are forecasting is required; add records of similar trials and of other drugs in the same class. The second group is documents: papers, protocols, analysis plans and regulatory reviews, supplied as text, Markdown or HTML. As for your PDFs, the run accepts PDF and Word files but cannot search them, so text, Markdown or HTML versions are the ones to supply.